A lag of roughly one hour is the cost of delivering per-user config to the Claude Office add-in through extension attrs, because they refresh with the token cache. They authenticate passively, by way of Entra token claims. An admin who wants to control refresh, and who accepts the work of actively validating the JWT in their own service, uses a bootstrap endpoint instead, where the refresh is set through `bootstrap_expires_at`.